A portfolio manager opens a draft research note and finds a chart of floating horizontal bars crossed by two vertical lines. He asks a colleague how to read it.

The chart is a valuation football field, as built in Task 4 of the initiating-coverage skill in Anthropic's financial-services repository. Each bar stands for one valuation method and runs from that method's low price per share to its high, with a dollar label at each end. The red dashed vertical line is the current share price, and the solid black vertical line is the target price. In the skill's sample data, DCF Analysis spans $48 to $62, Trading Comps (NTM) spans $45 to $57 and Precedent Transactions spans $52 to $66, with the current price at $50 and the target at $55.